The semester starts Monday, and a criminal defense clinic professor wants students drafting with AI help on day one. He asks what has to be settled before that can happen.

Anthropic's `legal-clinic` plugin (repository anthropics/claude-for-legal) answers in its `cold-start-interview` skill, the one-time clinic setup. Four ethical and confidentiality preconditions must be confirmed with the clinic's supervising attorney and the school's IT or ethics office, both before the professor interview starts and before any student uses the plugin on a real client matter. The skill says: "Do not skip this step." The four are:

1. Account tier and data-handling terms.
2. Client consent and disclosure practices for AI-assisted work.
3. How privileged and confidential material is handled.
4. Practice-area heightened-confidentiality considerations.

Claude captures the professor's answers to each, so he should bring the IT or ethics office in before Monday.